**What address does a self-hosted Claude Managed Agents server bind to if I don't configure one?**

It listens on `127.0.0.1:8400`. The setting is `server.addr`, which in the server's YAML settings file means the `addr` key nested inside the `server` section:

```yaml
server:
  addr: 0.0.0.0:8400
```

The matching environment variable is `CMA_SERVER__ADDR`. A variable wins over the file, and the file wins over the default. To confirm which value took effect, read the startup log: the server prints the settings you set and most defaults along with their origin, for example `server.addr=0.0.0.0:8400 (file)`.